**One tweak looked good earlier in my Claude API latency testing, but switching it off in the final setup makes no difference. It can't hurt to leave it in, right?**

Take it out. A measured latency-optimization search, which weighs many changes on an eval, removes each kept change once from a chosen result to see what it contributes. If the removal changes nothing measurable on what the change targets, the change leaves the result, because fewer changes is better. An earlier "kept" status doesn't protect it: that status came from a measurement against the baseline (your current setup), while the removal tests it alongside the other changes, and changes interact. Judge it on its own target, such as the wait it was meant to shorten.